**Briefing: The LinkSquares Plugin on the Claude Marketplace**

**What it is.** LinkSquares is a plugin for Claude, listed at claude.com/marketplace/plugins/linksquares. It is presented as a way to automate legal intake and contract intelligence. From within Claude, its users can search their contract data, manage legal requests and create agreements.

**Who it is for.** According to its marketplace listing, LinkSquares is "purpose-built for legal and business teams." The same listing claims that the plugin helps those teams move work forward faster, and it credits two things for this: trusted contract data and AI-powered workflows, both available directly within Claude.

**What it provides.** The plugin comes with 14 tools, meaning named operations that become available in Claude. In the order that the listing gives them, they are:

1. `create_agreement`
2. `download_agreement`
3. `get_full_document_text`
4. `legal_request_action`
5. `legal_request_comment`
6. `list_contract_templates`
7. `list_legal_requests`
8. `list_uploaded_files`
9. `render_file_upload_widget`
10. `search_documents_public`
11. `search_results_public`
12. `show_legal_request`
13. `start_contract_template`
14. `update_form_field`

**How the tools relate to the summary.** Each of the three advertised activities is echoed in the tool names. Creating agreements corresponds to `create_agreement`, managing legal requests corresponds to the names that contain `legal_request`, and searching contract data corresponds to the two names that begin with `search_`.

**Where to add it.** The marketplace listing carries an "Add to Claude" link, which opens in a new tab.